**Q: Am I right that connecting Claude to Lifesight goes by my own account's permissions, and that I can disconnect later?**

Right on both counts. The Lifesight connector for Claude authenticates with OAuth, the authorization protocol. After that, access follows the workspace membership and permissions of your Lifesight account, so what Claude can reach through the connector is governed by the workspaces that you belong to and the permissions that you hold in them. If you decide to end the link, you can revoke the connection, and you do that in Lifesight, the marketing measurement platform that the connector links to Claude.